**Keeping per-call data from an MCP Inspector load run**

Joining individual calls against server logs, plotting latency over time or building a custom histogram all need a record of each call, which the aggregate latency and error-rate summary does not provide. The MCP Inspector CLI produces that record when a `--load` run is given `--output <path>`. Each measured call becomes a single NDJSON line, ordered by when the call completed. Warm-up calls are left out of the file, and stdout continues to receive the summary as usual.

```bash
mcp-inspector --cli <server> --method tools/call --tool-name lookup \
  --load --load-requests 1000 --output calls.ndjson
```